**Our firewall blocks unknown traffic by default. What do I allowlist so Claude can get through to our remote MCP server?**

Use Anthropic's list of outbound IP addresses. That list is the reference for remote MCP server developers who have to allowlist Anthropic, whether the control is a firewall rule or a conditional access policy. While you're reviewing that network layer, also check that any reverse proxy, API gateway, or WAF sitting in front of your token endpoint isn't holding back responses. Claude allows 10 seconds for OAuth discovery, registration, and token endpoints and 30 seconds for refresh token requests, and it treats anything slower as a failure.